**Q: Somebody on my team insists Microsoft Foundry is base64-only for Claude PDFs. Are they right?**

Not quite. Microsoft Foundry lists PDF support for all Claude models through the Messages API, and its condition is a different one: a PDF referenced through a `file_id` source works only with a Hosted on Anthropic deployment.

A `file_id` source is the form in which the `document` block names a file uploaded earlier with the Files API:

```python
{"type": "document", "source": {"type": "file", "file_id": file_upload.id}}
```

With a Hosted on Anthropic deployment, that block is an option. On any other Foundry deployment, don't rely on it, and send the PDF as base64 data in the request instead. Your teammate may be thinking of Amazon Bedrock or Claude Models on Google Cloud (Google managed), where the base64-only rule does apply.